Session creation in a music-practice planner began failing with a 400 `agent_model_required` error. The developer had written a "reset to basics" run that blanked out each per-run setting, the model included, expecting some fallback to be chosen.

Claude Managed Agents (beta) offers no such fallback. In an `agent_with_overrides` object, which adjusts an agent's configuration for a single session, `null` clears fields such as `system` and `skills`. The `model` field is the one that can never be cleared, since a session always needs a model, and sending `null` for it produces exactly that error.

There are two valid choices. Omit `model`, and the session inherits it from the agent version it references. Or supply a real value such as `{"id": "claude-sonnet-5-6"}`, which replaces the agent's `model` object in full. The reset run only has to leave the key out.